Anthropic's approval to offer Enterprise Frontier Safeguards (EFS) to customers has a limit: not every approved company can offer it for a promptable offering. That term covers products whose end users send open-ended prompts and get open-ended output. A company with such a product that is unsure whether it qualifies should ask Anthropic before starting the setup, through its Anthropic account team or, if it has none, the Anthropic sales team. EFS for customer traffic is in beta and keeps safety data in a bucket that the company or its customer holds.